Sixty minutes is the longest that a customer's OAuth access token can bill Claude requests in Claude Platform Linked billing (beta). A job that runs longer for that customer needs a replacement in time. To get one, the back end trades the customer's refresh token for a new pair of tokens. Both old values are then on their way out: the submitted refresh token has been replaced, and the prior access token stops being accepted within a few minutes. That exchange takes place at the token endpoint on `auth.claude.com`.